`webhook-timestamp` and `created_at` are two different clocks on a Claude Managed Agents (beta) webhook. The `webhook-timestamp` header is stamped when a delivery attempt is signed, and each retry gets a new one so the SDK's freshness check doesn't reject it. The payload's `created_at` tells when the event occurred, which makes it the one to read for event time. The field is spelled `createdAt` in the Java and PHP SDKs and `CreatedAt` in the C# and Go SDKs.